Say a documentation server speaking Model Context Protocol (MCP) runs in your private network behind a tunnel on Claude Platform (MCP tunnels are in research preview). To call it from the Messages API you supply an address via the MCP connector; for an agent, you attach that address in the Claude Console. The tunnel's proxy matches requests to the server by it, also checking upstream IPs against an allowed range. That address is the server's tunnel hostname, for example `docs.<your-tunnel-domain>`.